Potters type half-remembered glaze names into a ceramics studio's assistant, and plenty of them match nothing in the studio's database. The lookup function throws an exception on an empty match, which ends the chat.

With the Claude Messages API, a custom search tool normally returns `search_result` blocks, meaning citable text with a source and title. When a search fails or finds nothing, the tool should return a plain text block that describes the outcome instead of raising an error. In the Python SDK:

```python
from anthropic.types import TextBlockParam, ToolResultBlockParam

empty_result = ToolResultBlockParam(
    type="tool_result",
    tool_use_id="toolu_01A09q90qw90lq917835lq9",
    content=[TextBlockParam(type="text", text="No results found.")],
)
```

A model such as `claude-opus-5-6` then explains the empty result to the potter, and the conversation continues. Plain text is valid here because this `tool_result` has no `search_result` block in it. Combining the two types in one tool result returns a validation error.